**Holding back a tool call during eager streaming**

With `stream=True` and `run_tools_eagerly=True`, the Anthropic Python SDK tool runner executes each tool as soon as its call is written. A particular call can be postponed to the end of the loop body if your code flags it on sight, before it has run. The flagging method is `runner.defer_tool_call()`. To see which calls are waiting, finish consuming the stream and then check `runner.deferred_tool_calls`.

```python
for stream in runner:
    for event in stream:
        if event.type == "content_block_start" and event.content_block.type == "tool_use":
            if event.content_block.name == "delete_file":
                runner.defer_tool_call(event.content_block)

    print(runner.deferred_tool_calls)
```